**What happens to a Claude Code workflow if the session restarts partway through?**

In cloud and Remote Control sessions, a workflow can continue by itself after a restart. That ability came with Claude Code 2.1.353, and it is stated for those two kinds of session.

The release made a second improvement, which concerns resuming. When some of a workflow's agents had finished out of order, a resumed workflow no longer runs them again. From 2.1.353 on, agents that had finished out of order are not rerun when the workflow picks up.